Ingrid's Claude Code mod launches a data export with `$.process.spawn`, the mods API call that streams a long-running command's output. One day the call failed, yet the exported files were on disk. She nearly added an automatic retry.

Another mod had refused the call late. A mod can refuse `$.process.spawn` after the command has produced output or exited, and nothing the command did is undone. The call rejects with a message that ends with one of two strings plus the refusing mod's reason:

* `$.process.spawn started, and a plugin withheld its result:` means the refusing mod hadn't read the output to the end. Claude Code stops the command if it's still running.
* `$.process.spawn ran, and a plugin withheld its result:` means that mod had read the output to the end, so the command had exited.

Ingrid checks which string appeared and inspects the export before rerunning it.